After restarting his agent application, Olu notices that a workflow fetched from a vendor's server now appears among the locally installed ones, with no sign of where it came from. He had saved the download into the folder that the app scans for local workflows.

The MCP Skills extension (`io.modelcontextprotocol/skills`) forbids this. It lets MCP servers serve skills, directories containing a `SKILL.md` file and optional supporting files, and host applications SHOULD cache verified content on demand. Hosts MUST exclude cached files from filesystem-skill discovery paths, meaning the locations searched for skills on disk. They MUST also preserve the files' MCP origin, including after a restart.

Olu should move the cache outside every scanned location and persist the originating server alongside each cached file, so that the vendor's skill is still recognized as MCP content at the next launch.